The team behind a museum audio guide uses Claude to write exhibit narration in English, Bengali, Arabic and Italian. Before each release someone reads the English text, finds it good and ships all four versions.

That check leaves three languages unmeasured. Claude's performance varies by language, with particularly strong capabilities in widely spoken ones, so an English result does not describe the rest. For a multilingual Claude application, the approach is to define success criteria and apply general evaluation methods to measure output quality in each supported language. Anthropic's guide "Define success criteria and build evaluations" covers those methods.

In practice, the team writes down what good narration means for its visitors, then runs the evaluation separately for English, Bengali, Arabic and Italian, submitting text in native script rather than transliteration. A language added later gets its own test too, including one that falls outside Anthropic's published benchmark table.